# Design Note: When to Adopt Programmatic Tool Calling in a Claude API Agent

## What it is

In programmatic tool calling, the agent's tools are called by code that Claude writes. Claude receives the final output of that code and none of the individual results. The feature is aimed at agents that make many tool calls where a simple rule can settle which results matter.

## What it saves

Suppose an agent checks how often each of an online store's 30 services fails, using one call per service. Normally the agent appends each result to the next request, so from then on every request contains all 30. Under programmatic tool calling, a few lines of code written by Claude make the calls, rank the results and keep 3. Claude never reads the other 27.

## The test for fit

The code exists before the first tool runs. That timing yields one question: can a rule for the results be written without seeing them?

- **Yes:** the feature fits. "Keep the 3 services that fail most" is such a rule.
- **No:** the fit is weaker, since Claude must read each result to choose its next step. Following a trail of logs, where one log points to the next, falls here.

## Where it belongs in the rollout

Programmatic tool calling should come first when results that Claude never needed to read are where the agent's tokens go. If the tokens go to tool definitions, begin with tool search. If they go to results that Claude no longer needs, begin with context editing (in beta). The remaining features can be added afterward where they also fit.